**Migrating beta file-list pagination in PHP**

Code that goes through the beta file list with `pagingEachItem()` was unaffected by the pagination change of 2026-08-31. Manual paging did change: `hasMore`, `firstID`, `lastID`, `beforeID` and `afterID` belonged to the old `Anthropic\Page` approach. Starting with Anthropic PHP SDK 0.45.0, the result exposes `nextPage` next to `data`, and requests paginate with `page` and `ids`. The class that `$client->beta->files->list()` now returns is `Anthropic\PageCursor`.

```php
$cursor = $client->beta->files->list(); // Anthropic\PageCursor
$nextPage = $cursor->nextPage;
```